**Q: I asked Claude Code for a table of every route in my app, and it ends with "… 140 more rows not shown". Did it lose the rest of my data?**

No rows were lost. In the terminal, Claude Code displays only the first 200 rows of a Markdown table that has more than 200, then prints a `… N more rows not shown` line. The limit applies to the display alone, and the complete table is still part of the conversation.

To get the whole table, run `/copy`, which copies every row, including the hidden ones. When a table is too big to read comfortably in a terminal, ask Claude to write it to a file instead and open it from there.